**Five mistaken assumptions about OpenTelemetry and the Anthropic Java SDK**

**"Every client picks up the tracing environment variables."** Only a client built with `fromEnv()` reads them, whether as `AnthropicOkHttpClient.fromEnv()` or as `.fromEnv()` on the builder.

**"Once exported, an environment variable wins."** Java system properties rank above it. The ones that override the environment are `anthropic.openTelemetry`, `anthropic.openTelemetryTracesContentMode` and `anthropic.openTelemetryTracesMaxContentBytes`.

**"Changing one option in code means restating all the others."** `OpenTelemetryOptions.fromEnv()` provides a base that keeps the options `fromEnv()` read. Call `toBuilder()` on it, change what differs, and hand the built result to the client builder. That builder's `openTelemetry(...)` method also accepts `false`, which disables tracing for the one client:

```java
var envOptions = OpenTelemetryOptions.fromEnv();
var client = AnthropicOkHttpClient.builder()
    .fromEnv()
    .openTelemetry(envOptions.toBuilder().tracerProvider(tracerProvider).build())
    .build();
var quietClient = AnthropicOkHttpClient.builder().fromEnv().openTelemetry(false).build();
```

**"The global tracer provider can be registered whenever it is convenient."** A tracer provider is the object that creates spans, the recorded units of work. In a global setup, `OpenTelemetrySdk.builder().setTracerProvider(tracerProvider)` ends with `.buildAndRegisterGlobal()`, and that has to run ahead of the first Claude API call to be traced. The client in that arrangement is simply `AnthropicOkHttpClient.fromEnv()`.

**"Linking API spans to my traces requires the SDK."** Java code that uses raw HTTP or another client can make the link by injecting the active span's trace context into the request headers:

```java
W3CTraceContextPropagator.getInstance().inject(Context.current(), requestBuilder, HttpRequest.Builder::header);
```